**I assumed the Dynatrace plugin just feeds logs to Claude Code. Is that all it brings in?**

No, logs are only one of the kinds of data. The Claude marketplace listing for the Dynatrace plugin names five that get pulled from your Dynatrace environment into the Claude Code session: root cause details, logs, metrics, traces and CPU/memory profiling. That means a session can draw on processor and memory profiling data, or on the details behind a problem's root cause, alongside the log records. The listing presents this data as the basis for investigating production issues, reviewing deployments and checking for vulnerabilities.